**I'm new to the Claude Security plugin and wondering how hands-off the Default Attack Surface Reduction stage is. Will traces or gates ever need a decision from me?**

They can. This stage of the attack-surface-analysis skill tells Claude to pause and ask you in two situations of that kind. The first is when a reachability trace, the code path followed from an entry point to the candidate code, cannot be completed but the candidate ranks high on complexity times exposure. The second is when a gate, the patch that cuts off access to unused code, cannot avoid changing behavior for some non-default configuration. In that case Claude is told to ask whether you are aware of the tradeoff.